A new pod's status is the key to diagnosing a Helm rollout of a Claude Enterprise MCP tunnel that doesn't finish. `Pending`, for instance, tells you to check whether the cluster has room for the pod that a rollout adds. Act on the status right away: the old pods keep serving only until they restart.